`!` commands are command lines in the body of a skill, the Markdown that follows the frontmatter in `SKILL.md`. When the skill is synced from a claude.ai account and Claude Code is running in a cloud session, these commands can run. They remain subject to Claude Code's usual permission checks. The handling of a synced skill's body depends on where the session runs, and a Cowork session on the desktop treats the same lines differently.